After a click, some typing and an Enter keypress, a podcast-directory lookup tool reports back only on the final step. Its next request to the Claude API is rejected.

With the browser use tool (`browser_toolset_20260801`), here on `claude-haiku-5-5`, every `tool_use` block in a multi-call turn needs its own `tool_result`, and all of them go in the next single `user` message. Each result is matched by `tool_use_id` and echoes `toolset_name`. A short text acknowledgment is typical content:

```json
{
  "type": "tool_result",
  "tool_use_id": "toolu_01D7FLrfh4GYq7yT1ULFeyMV",
  "toolset_name": "browser",
  "content": "Clicked element ref_3."
}
```

Three calls therefore mean three results. Pressing Enter in the search box loads a results page, so the `key` result also carries a `browser_state` block, the block that reports tab state, with the tab's updated URL.